Anthropic's single-agent-loop-kit includes two controls among its rules for tools built during a fold. Tools that change something are marked, so the harness can put an approval step in front of them. Separately, the code that executes the main agent's tool calls should accept the tools it was given and nothing else; an arbitrary tool name must not be passed through to a shared backend.